An engineering lead setting up a shared codebase wondered what the people who build her team's coding assistant put into their own repositories. Anthropic addressed that question in "How we Claude Code," a workshop by Thariq Shihipar of Anthropic, scheduled for May 7, 2026 at Code w/ Claude 2026 San Francisco, Anthropic's developer conference. The workshop was designed to show how Anthropic engineers actually use Claude Code day to day, and its method was hands-on. Attendees were to configure a real repo the way Anthropic does internally, in the words of the description "the way we do internally." Four kinds of configuration were named for that work: project context files, custom commands, hooks, and subagents.